`client.beta.agents` is one of four spellings of the path to agents in Claude Managed Agents (beta) across the Anthropic SDKs. It applies to Python, TypeScript and Ruby. Java and Rust write the path with method calls, Go capitalizes it, and PHP uses arrows:

```
client.beta.agents        Python, TypeScript, Ruby
client.beta().agents()    Java, Rust
client.Beta.Agents        Go
$client->beta->agents     PHP
```